`@JsonClassDescription` and `@JsonPropertyDescription` are Jackson annotations from `com.fasterxml.jackson.annotation` that describe tools for the beta tool runner in the Claude API's Java SDK. The tool runner executes tools automatically when Claude calls them, and each tool has an input class. `@JsonClassDescription` goes on that class and supplies the tool description. `@JsonPropertyDescription` goes on each public field and supplies the description of that one parameter.

```java
import com.fasterxml.jackson.annotation.JsonClassDescription;
import com.fasterxml.jackson.annotation.JsonPropertyDescription;

@JsonClassDescription("Get the current weather in a given location")
static class GetWeather {
    @JsonPropertyDescription("The city and state, e.g. San Francisco, CA")
    public String location;

    @JsonPropertyDescription("Temperature unit, either 'celsius' or 'fahrenheit'")
    public String unit;
}
```